# Design note: how a forecast request moves through the Go MCP weather server

The `get_forecast` tool of the Model Context Protocol (MCP) weather server, written with the MCP Go SDK, starts from coordinates. They arrive in `ForecastInput`, whose fields are both `float64`. `Latitude` is tagged `json:"latitude" jsonschema:"Latitude of the location"`, and `Longitude` is tagged `json:"longitude" jsonschema:"Longitude of the location"`.

Requests to the National Weather Service API go through one generic helper, where `T` is the struct to fill:

```go
func makeNWSRequest[T any](ctx context.Context, url string) (*T, error)
```

It creates a GET request with `http.NewRequestWithContext`, adds a `User-Agent` header and `Accept: application/geo+json`, sends the request with `http.DefaultClient`, and decodes the JSON reply into `T`. The first lookup uses it as follows, with `NWSAPIBase` set to `"https://api.weather.gov"`:

```go
pointsURL := fmt.Sprintf("%s/points/%f,%f", NWSAPIBase, input.Latitude, input.Longitude)
pointsData, err := makeNWSRequest[PointsResponse](ctx, pointsURL)
```

`PointsResponse` holds the `forecast` URL. A second call fetches that URL as a `ForecastResponse`, which contains `ForecastPeriod` entries covering `name`, `temperature`, `temperatureUnit`, `windSpeed`, `windDirection` and `detailedForecast`. Alerts have their own types: `AlertsResponse`, `AlertFeature` and `AlertProperties`, the last holding `event`, `areaDesc`, `severity`, `description` and `instruction`. Unlike `ForecastInput`, these response structs have `json` tags and no `jsonschema` tags.

The helper reports failure through its `error` result in these situations:

| Situation | What the error contains |
|---|---|
| The request can't be created | The cause, wrapped with `%w` |
| Sending fails | The URL and the cause, wrapped with `%w` |
| Status isn't `http.StatusOK` | The status code and the response body |
| JSON decoding fails | The cause, wrapped with `%w` |